**Q: I have a profile set up in the Anthropic CLI, but I suspect something in my shell environment is overriding it. How would I know what it is?**

Read the note that the CLI prints on stderr, the standard error stream. The Anthropic CLI (`ant`) prints it when `ANTHROPIC_API_KEY` or `ANTHROPIC_AUTH_TOKEN` overrides a profile. Version 1.43.0, released on 2026-10-19, changed that note so that it names three things: the variable, the profile and the fix.

On 1.43.0 or later, the message tells you which of the two environment variables is responsible and which profile it displaced. If your script discards stderr, you won't see the note.